**Reining in the add-ons that developers install**

Developers at a design agency have added their own automation, helper servers, and customizations to their coding sessions. Lukas, the only administrator, has been asking people in chat to remove them, and he wants something sturdier than reminders.

These add-ons matter because in Claude Desktop Code sessions, hooks that run a command, local (stdio) MCP servers, and Claude Code mods all run outside the sandbox that limits shell commands. They can reach hosts outside `allowedEgressHosts` and change files outside `allowedWorkspaceFolders`.

Lukas takes three steps to limit which of them run:

1. Turn off user hooks.
2. Stop user-installed mods from loading.
3. Set `isLocalDevMcpEnabled` to `false`.

The steps address hooks, mods, and local MCP servers. Other processes that Claude Code starts also run outside the sandbox, even where it is running.